A person who wants Claude connected to their complete longitudinal health history, the full record of their health across time, can find a plugin made for that purpose in the Claude marketplace. Its tagline is "Your complete health history structured for Claude," and the plugin is called Health Data Avatar, or HDA for short.